**Two webhook duties for an unattended agent (Python)**

When a Claude Managed Agents scheduled deployment fires, it creates a session with no client attached. A backend that supervises such runs has two separate jobs. The feature is in beta, and the Python SDK sets the `managed-agents-2026-04-01` header automatically for `client.beta.deployment_runs.*` calls.

**Duty one: learn how the trigger went.** A deployment run is the record of one trigger attempt. A `deployment_run.*` webhook event carries that run's ID in `data.deployment_run_id`. Pass the value to `retrieve`, or call `GET /v1/deployment_runs/{deployment_run_id}` over raw HTTP:

```python
def report(run_id):
    run = client.beta.deployment_runs.retrieve(run_id)
    print(run.created_at, run.session_id or run.error.type)
```

Manual runs do not emit `deployment_run.*` events. Listing shows a deployment's history without relying on webhooks, either in full or narrowed to failures with `has_error=True`:

```python
for run in client.beta.deployment_runs.list(deployment_id=deployment.id):
    print(run.created_at, run.session_id or run.error.type)

for run in client.beta.deployment_runs.list(deployment_id=deployment.id, has_error=True):
    print(run.created_at, run.error.type, run.error.message)
```

**Duty two: answer approvals.** Some tool calls pause until someone approves them: calls under `auto` with no determination, and calls under `always_ask`, which is the default for MCP tools. Nobody is connected to respond, so the answer has to come from a handler for the `session.status_idled` webhook. Without one, the run waits indefinitely.

Async tools add a gap. If the deployment sets `async_tools` to `{"type": "enabled"}`, `session.status_idled` might not fire for a call that needs approval. The backend must then also list the events of sessions whose status is `running` and answer what it finds there.